Audience and renewal of a terminal login token are both handled by one list in the settings file of a self-hosted Claude Managed Agents server. The token's `aud` claim has to be a value from the issuer entry's `audiences`, such as `api://cma-server`, and the identity provider needs certain scopes to issue it that way. Expiry normally sends the developer back to `cma-server-admin login`, unless the scope `offline_access` lets the `ant` CLI renew the token. Both kinds of scope belong in `login_scopes`, for example `login_scopes: [openid, cma-server.access]` extended with `offline_access`.